Account setup, access, and SDK installation are the three steps that precede client code edits in a migration from Claude Models on Google Cloud (Google managed) to Claude Models on Google Cloud (Anthropic managed). Complete every account setup step. For access, grant the IAM role `roles/claude.user` to each identity that calls the new offering, and set the project and workspace ID as environment variables. Then install the SDK package that provides the new client. Workloads relying on a zero data retention (ZDR) arrangement need a review of the data retention terms before they move.